**Q: Our staging site has a normal name like `staging.example.com` but resolves only to private addresses. Can I stop the built-in browser's prompts for it in Code sessions on Claude Desktop 3P?**

In version 20.12914.0 or later, the question in a Code session on the device offers **Always allow** for such a site. After you confirm in a second window, Claude reads, clicks, and types there in Code sessions without asking. In **Auto mode**, it also runs scripts there.

Where `mcpPersistentAlwaysAllowEnabled` or `autoModeEnabled` is `false`, the choice isn't offered, and a choice you made earlier doesn't count. The option might not be available in organizations managed from the Enterprise Admin Console, and it doesn't apply in a scheduled task's run.